**Q: Someone forwarded me a link to a page Claude Tag published in a Slack channel I have no access to. It won't show. What now?**

That's expected. The page is an artifact, and a person who has neither access to its source Slack channel nor a share can't see it, even with the link.

If you're signed in to the organization, select **Request access**. A member of the source channel who has a Claude account in the organization can then approve or decline your request. They'll find it under the page's **Share** button.